A travel booking app has a lead agent that delegates flight and hotel searches to helper agents. Its developer started building a lookup table mapping each pending request to the helper that made it, so replies could be delivered to the right place.

Claude Managed Agents (beta, header `managed-agents-2026-04-01`) handles that delivery. Each subagent works in its own session thread, and the server routes your response to the correct thread automatically. Pick the event type by what was asked. For a permission request, post `user.tool_confirmation` with `tool_use_id`. For the result of a custom tool, post `user.custom_tool_result` with `custom_tool_use_id`.

Here is an approval in Python, where `event_id` identifies the pending call:

```python
client.beta.sessions.events.send(
    session.id,
    events=[
        {
            "type": "user.tool_confirmation",
            "tool_use_id": event_id,
            "result": "allow",
        }
    ],
)
```

The event goes to the session and names no thread.